**Since a prebuilt plugin seed sits on local disk, does it bypass our marketplace allowlist? And can I build it from any branch?**

No bypass exists. A Claude Code seed is a plugins directory populated at build time, and each marketplace in it has a recorded source. The managed allowlist (`strictKnownMarketplaces`) and blocklist (`blockedMarketplaces`) check that recorded source as well, so your policy has to allow the source you built the seed from.

As for branches, look at what your settings declare. If user or managed settings list the seed marketplace's name under `extraKnownMarketplaces`, build the seed from the source and `ref` given in that entry. A seed built from a different repository or `ref` than the declared one doesn't meet that rule.